**How to set up Claude Code in VS Code and keep sessions easy to find**

These steps rely on Claude Code features released in December 2025, with each version noted.

1. **Move Claude Code to the right side.** The VS Code extension gained support for the secondary sidebar in 2.0.56 (December 2, 2025). With it, Claude Code could appear in the right sidebar while the file explorer remained on the left. Two conditions applied: VS Code had to be version 1.97 or later, and the sidebar had to be set as Preferred Location in the config.

2. **Name a session worth returning to.** Named sessions were added in 2.0.64 (December 10, 2025). Run `/rename` and give the session a name.

3. **Resume by name.** Inside the REPL, the interactive Claude Code prompt, use `/resume <name>`. From a terminal, pass the name as a flag. For a session called `billing-refactor`:

```bash
claude --resume billing-refactor
```

4. **Browse when the name is forgotten.** Version 2.0.64 improved the `/resume` screen by grouping forked sessions. It also added two keyboard shortcuts there, P for preview and R for rename.

5. **Consider `.claude/rules/`.** Support for that directory arrived in the same 2.0.64 release.

6. **Review usage habits.** As of 2.0.64, `/stats` reported figures such as the favorite model, a usage graph and a usage streak.

One more change in 2.0.64 called for no setup step: the release made auto-compacting instant.